**Can you force Claude to take a screenshot through `tool_choice`?**

Not by naming the member: the Claude API answers `invalid_request_error` when a `tool_choice` of type `tool` points at `screenshot`, another member, or `browser` itself. The same error follows if you declare the toolset twice, give its entry a `name`, or call a different tool `browser`. The browser use tool is declared once and by type alone:

```json
{ "tools": [{ "type": "browser_toolset_20260801" }] }
```